The `sub` value delivered to an app through signing in with Claude, currently in beta, is always of the pairwise type. A developer reading the discovery document at `https://identity.anthropic.com/users/.well-known/openid-configuration` might expect a public subject to be possible, because `public` is listed next to `pairwise`. That listing, in the `subject_types_supported` field, does not change what the app receives.